`experimental` is an optional field of `ServerCapabilities`, the type that describes what a Model Context Protocol (MCP) server may support in the 2026-07-28 schema. It holds the experimental, non-standard capabilities that the server supports. The value is a map: each key is a string, and each value is a JSON object (`JSONObject`).

```ts
experimental?: { [key: string]: JSONObject };
```